**Onboarding memo: a study order for engineers who own our Claude API bill**

Welcome to the team. Work through these three topics in order, because they run from the broadest cost lever to the narrowest.

**First, prompt caching.** Anthropic sorts its cost levers into free wins, which lower spend at the same quality, and tradeoffs, which exchange cost for intelligence. Prompt caching, which caches repeated context, is the biggest of the free wins, and Anthropic recommends turning it on for any workload on any model. Learn its setup, its cache lifetimes, and its diagnostics. Do not memorize one price for a cache read, since that price depends on the model. The other free wins are token hygiene, a prompt audit against the model being run, and batch processing at 50% off for work that can wait up to 24 hours.

**Second, the runnable notebook.** Open Anthropic's cookbook "Cost optimization on the Claude API" and execute it. The notebook applies cost levers to a working agent individually, and after every step it shows the cost per task. Cost per completed task is also the measure that Anthropic recommends when comparing models, in place of price per token.

**Third, multimodel patterns.** Watch Anthropic's webinar "Building on the Claude Platform", which is a walkthrough of the advisor pattern and the orchestrator pattern. Those are the two shapes in which Anthropic measured adding a second model to a workload. This topic comes last because multimodel architectures are narrower levers and count as tradeoffs. In an October 2026 coding benchmark on Claude Managed Agents, Claude Opus 5.5 with Claude Haiku 5.5 subagents and no added prompt cost 30% less than Claude Opus 5.5 alone at `medium` effort and passed 3.3 percentage points fewer attempts.